**My slash command picker shows commands in a different order since I bumped the TypeScript Agent SDK. `/compact` jumped toward the top. Did I break my sorting?**

The list itself changed. Claude Agent SDK for TypeScript 0.3.346 reordered both the result of `supportedCommands()` and the `slash_commands` field in the init message. Among Claude Code's own commands, the most used ones, such as `/compact`, now come first.

If your picker displays either list as received, it will show this order on 0.3.346. If you want a different order, or you have tests that compare against the earlier sequence, sort the list in your own code or update the expected values.